**`SELF_HOSTED_RUNNER_MAX_LIFETIME_GRACE_MS`**

`SELF_HOSTED_RUNNER_MAX_LIFETIME_GRACE_MS` changes the grace window a Claude Code self-hosted runner applies when a session reaches the `--kill-session-after-min` limit. The default is 15 minutes. On a runner on v2.1.260 or later, reaching the limit starts this window and the session isn't terminated outright. Before v2.1.260, the runner terminated every session at the limit, after waiting at most the grace window for a running turn to finish. Self-hosted environments are in public beta on Team and Enterprise plans.